A property management company plans a multi-hour agent job: update lease templates in a repository, then run a script that emails every tenant. The developer's draft prompt has the agent save everything at the very end and send all notices with one command.

On Kubernetes and Docker Compose, self-hosted Claude Managed Agents stops a sandbox after about 1 hour, even mid-turn, and continues in a new one. Two habits prepare for this. In a long turn, have the agent upload or push its work as it goes, for example by running `git push` after each batch of templates. Also avoid commands that cause harm if they run twice.

The second habit matters because an interrupted tool call runs again from the start, or returns an error if your client approved it. A rerun of the bulk email could message tenants twice, so the script should skip anyone already notified.